A bicycle repair shop's parts-sourcing agent, running on `claude-sonnet-5-5`, fills a cart on one wholesaler's site and then needs a compatibility chart from a manufacturer's site. The developer has been launching a second browser session for each lookup.

The browser use tool on the Claude API (`browser_toolset_20260801`) handles this inside the one browser that the application runs, through four member tools that are on by default. `new_tab` opens a tab and makes it the active one. `list_tabs` reports which tabs exist. `switch_tab` makes the tab named by its required `tab_id` active, and `close_tab` closes a tab by `tab_id`. Returning to the cart looks like this:

```json
{
  "type": "tool_use",
  "id": "toolu_01N7gVzFEfZjLjgsYwnrPgrF",
  "name": "switch_tab",
  "toolset_name": "browser",
  "input": { "tab_id": "tab-1" }
}
```

The application's automation code has to update its record of the active tab after both `new_tab` and `switch_tab`, because each one changes it.